Someone halfway through typing a message to Claude Code, Anthropic's agentic coding tool, may find that a question or a request for permission is on hold. Pressing Ctrl+S stashes the draft and makes it possible to respond, and so does sending or clearing it. This waiting behavior for questions and permission prompts was introduced in Claude Code 2.1.339.